# Worked example: two connected questions with `ClaudeSDKClient` in Python

The goal is to have an agent built with the Python Claude Agent SDK analyze an auth module and then refactor it, with the second request building on the first. `ClaudeSDKClient` suits this because it manages session IDs internally.

```python
import asyncio
from claude_agent_sdk import (
    ClaudeSDKClient,
    ClaudeAgentOptions,
    AssistantMessage,
    ResultMessage,
    TextBlock,
)


def print_response(message):
    if isinstance(message, AssistantMessage):
        for block in message.content:
            if isinstance(block, TextBlock):
                print(block.text)
    elif isinstance(message, ResultMessage):
        cost = (
            f"${message.total_cost_usd:.4f}"
            if message.total_cost_usd is not None
            else "N/A"
        )
        print(f"[done: {message.subtype}, cost: {cost}]")


async def main():
    options = ClaudeAgentOptions(
        allowed_tools=["Read", "Edit", "Glob", "Grep"],
    )

    async with ClaudeSDKClient(options=options) as client:
        await client.query("Analyze the auth module")
        async for message in client.receive_response():
            print_response(message)

        await client.query("Now refactor it to use JWT")
        async for message in client.receive_response():
            print_response(message)


asyncio.run(main())
```

The word "it" in the second prompt resolves correctly because both `client.query()` calls go through one client instance, so they belong to one session (the accumulated conversation history). No `resume` option and no session ID appear anywhere. After each query, `client.receive_response()` yields the messages for that current query.

The `async with` block opens and closes the connection. A program that wants direct control can call `connect()` and `disconnect()` itself instead.

`print_response` filters the stream down to what a person would read. From an `AssistantMessage` it prints the text of each `TextBlock`. From a `ResultMessage` it prints the subtype and the cost, falling back to `N/A` when `total_cost_usd` is `None`. Each query therefore ends with a status line such as `[done: success, cost: $0.0042]`.